**Setting a workflow's title, description and stages (TypeScript Agent SDK)**

A dynamic workflow, run by the `Workflow` tool in Agent SDK v0.3.149 or later, takes its title and description from the script itself. Passing `title` or `description` in the tool input has no effect. Both come from the `meta` block, the literal that has to open an inline script supplied in the `script` field:

```typescript
export const meta = { name, description }
```

To show agents under named stages in the progress view, add the optional `phases` array to `meta`. After that opening, the body is written with `agent()`, `parallel()`, `pipeline()` and `phase()`.